**The Webflow listing's message to newcomers**

The Webflow listing on the Claude marketplace tells people new to Webflow that they do not need to learn the product first. It describes what an agent builds as a real website with production hosting and a content management system behind it. The listing contrasts this with a code export, which the user would then be responsible for maintaining.